**As a Claude admin, what are my options for getting skills and plugins out to people?**

There are three distribution routes. The first is admin-provisioned skills, where you provision a skill (instructions telling Claude how to do a task) for users, for example a branding skill given to everyone. The second is group-scoped plugins, where you control which groups see or auto-install a plugin (a package of skills and connectors), such as one available only to Legal. The third is a GitHub-synced marketplace. For setup, look for the guides titled "Provision and manage skills for your org", "Manage plugins for your organization" and "Customize plugin access by group".